sec-default, the Claude Code security mod for organizations, continues `session.info`, `session.redact` and `state.get` of a value under `engine` past the user tier, where a person's plugins sit. No user hook can then rewrite what a caller reads of the session, its `dataRules` included. None sees a text handed in for masking or changes what comes back, and none rewrites the mode, the rules or any other engine value that a caller reads. A person's plugin still makes these calls and reads the values, and a plugin's own state values pass.